**Q: As far as I know, Anthropic offers exactly three ready-made tools for Claude: code execution, web search and computer use. Is that the complete list?**

It isn't. Those three are the ones covered in the Claude Academy course on tool use with the Messages API, which may be why they look like the whole set. Anthropic provides other tools as well, and its Tool reference lists them all, so that is the place to check whether a provided tool already covers what you need.

If you want guides and code examples for building with tools rather than a list of them, look at the Tools category of the Claude Cookbook.